Two developers at a small travel-software firm sketch out an AI agent meant to run for several hours, and the whiteboard fills with plumbing before they reach the actual task. They need somewhere for the agent to run, and they need some means of keeping track of how far it has got.

Anthropic names these same two pieces as the usual cost of running an agent for hours: building an environment to run it, and building a way to save its progress. With Claude Managed Agents for Amazon Bedrock, AWS operates the service that handles both, so neither is something the two developers would build themselves. Anthropic announced the offering at AWS re:Invent, where it was described as being in public preview.